**Q: My understanding is that a bot built on the Zoom Meeting SDK for Linux has to be the meeting host before it can get raw audio or video. Is that correct?**

No, being host is just one of four ways in. The partner-built Zoom plugin for Claude, in the anthropics/knowledge-work-plugins GitHub repository, has a Meeting SDK skill whose Linux reference says raw data access requires any one of these:

1. Host status
2. Co-host status
3. Recording permission from the host
4. A recording token, identified as `app_privilege_token`

A bot that is neither host nor co-host still qualifies if the host gives it recording permission or if it has a recording token. With none of the four, it does not meet the requirement for raw data.